# Anatomy of an effective organization settings response

`GET /v1/compliance/organizations/{organization_id}/settings` in the Compliance API returns the settings enforced for an organization once all policies are applied. A successful call (status 200) has this shape:

```json
{
  "api_keys": [
    {
      "id": "id",
      "created_at": "2019-12-27T18:11:19.117Z",
      "created_by_id": "created_by_id",
      "is_active": true,
      "name": "name",
      "scopes": [
        "string"
      ],
      "expires_at": "2019-12-27T18:11:19.117Z",
      "type": "compliance_api_key"
    }
  ],
  "organization_id": "organization_id",
  "settings": [
    {
      "name": "access_transparency_enabled",
      "value": true,
      "type": "boolean"
    }
  ],
  "type": "effective_organization_settings"
}
```

Four members make up the outer object: `api_keys`, `organization_id`, `settings` and `type`. The outer `type` labels the whole payload as `"effective_organization_settings"`.

The `settings` member is an array rather than a map keyed by setting name. Each element pairs a `name` with a `value` and states a `type`. The element shown here is the Access Transparency setting, whose name is `access_transparency_enabled` and whose type is `boolean`. It reports whether that arrangement with Anthropic is in place at the organization level, and it is always included in the list. Other elements hold structured values: `default_model` has an object as its value, and `model_access` has an array of objects.

The `api_keys` member describes the Compliance API keys configured for the organization hierarchy, in ascending order of creation time. One entry holds eight fields: `id`, `created_at`, `created_by_id`, `is_active`, `name`, `scopes`, `expires_at` and `type`. The `scopes` field is an array of strings, and the entry's `type` is `"compliance_api_key"`. These entries are metadata only, because a key's secret value never appears in the response.